**After pulling all that org data, does the TRES Finance ERP rule skill have Claude show me a big analysis? What is it looking at?**

Step 3 of `tres-erp-rule-suggestions` is internal. Claude is told to read all files in `data/<org_name>/` and build its understanding without dumping a wall of text. The checklist is for its own use:

1. Verified asset classes from `transaction_profile.txt`, with exact names, never invented or guessed.
2. Tags grouped by purpose, such as clearing, DeFi or expenses.
3. Available accounts from `chart_of_accounts.txt`, by type, with UUIDs.
4. Existing rules from `existing_rules.txt`: coverage, gaps and naming convention.
5. Wallets from `wallets.txt`, grouped by purpose.
6. The wallet-to-asset mapping, showing which wallet holds which verified assets.